Dial-in details, phone country details, transcription data and chat messages have dedicated classes in the Zoom Video SDK for Linux. The Zoom plugin for Claude files them under Session & Messages in its API reference. Dial-in info is `IZoomVideoSDKSessionDialInNumberInfo`, and phone country info is `IZoomVideoSDKPhoneSupportCountryInfo`. On the transcription side, a language is an `ILiveTranscriptionLanguage` and a message is an `ILiveTranscriptionMessageInfo`, both named without the `IZoomVideoSDK` prefix. A chat message is an `IZoomVideoSDKChatMessage`.